Oscar built a Claude plugin for writing construction bids and has been emailing the file to fellow estimators. Plugin sharing replaces that, provided his organization has it turned on.

He navigates to Customize > Plugins, finds the plugin, clicks the three-dot "..." menu beside it, and selects "Share." He then picks recipients and clicks "Share" to finish. On Team and Enterprise plans, he can enter the names or emails of specific colleagues. On Enterprise plans only, he can choose a group that his organization has already set up, which requires the Share with groups toggle.

Only a plugin that he uploaded or created in Customize can be shared. Plugins added from a marketplace can't be. If Oscar sees no option to share, he should check with his organization owner.